Rhizome AI's listing in the Claude Marketplace groups its European Union material under the heading "EMA and EU". The plugin's datasets in that group cover EPARs, guidelines, committee documents, orphan and PIP decisions, trials from CTIS and EU CTR, EudraLex, MDCG guidance and EUDAMED. These are among the health authority databases that Rhizome says it ties its answers to.